To point a setting at one built-in tool, Claude Managed Agents (beta) needs to know which tool is meant. You tell it by writing the tool's name, for example `glob` or `grep`, into the `name` field of an entry in the toolset's `configs` array. Repeating the value in `type` is allowed and can be skipped, so both entries below are valid. Developers using C# or Go will find these fields spelled `Name`, `Type` and `Configs`.

```json
[
  { "name": "glob", "enabled": false },
  { "name": "grep", "type": "grep", "enabled": false }
]
```